**Q: My understanding is that even with a self-hosted environment, the Claude Managed Agents loop itself stays with Anthropic and only the tool calls run on my side. Have I got that right?**

You have. Claude Managed Agents sets its own security boundary by keeping two things apart: the agent loop runs on Anthropic's servers, and the agent's tool calls execute in a separate sandbox. With a self-hosted environment, you are the one who runs that sandbox. The OpenShell demo in the anthropics/claude-quickstarts repository builds on this split. It adds another layer of control to the sandbox you run, using NVIDIA OpenShell, a runtime for agents that enforces a policy you write.